**Models with a 1 million token context window in Claude Code**

Fable models, Sonnet 5 and later, Haiku 5.5, Opus 4.6 and later, and Sonnet 4.6 support a context window of 1 million tokens in Claude Code. Picking one of them is the answer when you need more room rather than a shorter conversation, which is what `/compact` or `/clear` would give you. Whether the extended context is available to you depends on your plan, and `[1m]` marks the model variants you can select for it.